Priya, a game studio's localization coordinator, sends text files and other assets for translation each week, then spends time checking whether they are finished and what they say. She wonders whether Claude can handle the sending and the checking.

Her studio uses General Translation, an AI localization platform for software teams, and the General Translation connector gives Claude tools for files and jobs. For uploads there are `create_file_uploads` and `create_asset_uploads`. For looking things up afterward there are `get_file_status`, `get_file_content` and `get_job`. With the connector, Claude can upload source files, queue translations into the project's locales, check translation progress, and download or review translated files. Priya asks for these steps in a conversation, within the projects her General Translation account can reach.